**I just took over as admin for our Claude Enterprise account, and a few engineers asked why their Claude Code sessions won't start in auto mode like the Pro ones will. Can I set that for the organization?**

You can. According to Anthropic's changelog, Enterprise admins can make auto mode the default in Claude Code through managed settings.

Your engineers see a difference because the change that starts August 14 applies to new Claude Code sessions on Pro, Max, and Team plans. On Claude Enterprise, auto mode stays opt-in, so the August 14 change does not make it the default there. Managed settings are the route Anthropic names for an Enterprise admin who wants auto mode as the default.